**Twenty-four tools, five outside the main groups**

Twenty-four tools give Claude access to CI/CD data and actions, and 19 of them deal with runs, workflows, jobs or deployments. The other five are `download_usage_data`, `get_me`, `get_orb`, `get_orb_source` and `validate_config`. This is the full tool list of the CircleCI connector, the Claude marketplace entry for the remote CircleCI MCP Server hosted by CircleCI.